**The `fallback` block under auto-resume**

A `fallback` block needs special handling in a streaming display when the Anthropic Python SDK's `BetaAutoResumeMiddleware` (automatic continuation of turns that stop early) is on. In that mode a fallback model starts the text again instead of continuing it, so text shown before the block can be repeated after it.

To keep it from appearing twice, clear the reply's displayed text since the last tool result when the block arrives, and send the history back unchanged. `text_stream`, the iterator over text deltas, omits the `fallback` block, so iterate over the stream's events with `async for event in stream`.